**A conversation about spending caps on long sessions**

Two engineers were pairing on a data-cleaning service built on Claude Managed Agents (beta, `anthropic-beta: managed-agents-2026-04-01`), where each job is a session with an optional `budget`, a cap on its cost.

**Priya:** This job has a cap of "500". Is that dollars?

**Tomas:** The amount is in cents, so that is $5. The session has consumed $3.20 of list cost so far.

**Priya:** Can I tighten it to $3?

**Tomas:** No. UpdateSession moves the cap in either direction, but the new figure has to exceed the list cost already consumed. "400" would pass, and so would "900".

**Priya:** Where do I send that?

**Tomas:** `POST /v1/sessions/{session_id}`, the same path that GetSession reads with `GET`. Agents follow that pattern too, with GetAgent and UpdateAgent sharing `/v1/agents/{agent_id}`.

**Priya:** What if I drop the cap for an hour and restore it later?

**Tomas:** Setting `budget` to `null` removes it for good on that session. Removal is one-way, so raise the number if you still want a limit.

**Priya:** Yesterday's job was created with no budget. I'd like to add one, plus a vault.

**Tomas:** Neither works. A budget cannot be added after CreateSession (`POST /v1/sessions`), and `vault_ids` is create-only, so the update gets rejected. You need a new session.

**Priya:** And giving this job another MCP server?

**Tomas:** That is allowed once the session is `idle`. Send `agent.mcp_servers`, or `agent.tools` for tools, in UpdateSession, and it overrides the configuration for that session alone. You can fix its `title` or `metadata` with that call as well.